Sealed Safety Data, the encrypted prompts, responses, and model reasoning from an Enterprise Frontier Safeguards (EFS, beta) workspace on Claude Platform on AWS, might go to Anthropic-managed storage until your bucket selection takes effect. A new workspace is not exempt, and neither is an organization with a Legacy Zero Data Retention (ZDR) arrangement. Limit the workspace to test requests with no sensitive data until 10 minutes after the first new object lands under `slab/` or `safeguards-data/slab/` in your bucket.